**`auto` depends on how the custom tool is described**

The `auto` permission policy in Claude Managed Agents relies on a custom tool's `name` and `description`. A tool placed under it therefore needs a description that states what the tool changes, so write the side effect into the text:

```json
{
  "type": "custom",
  "name": "cancel_order",
  "description": "Cancel an order and mark it as cancelled in the order database.",
  "input_schema": {
    "type": "object",
    "properties": {
      "order_id": { "type": "string", "description": "Order to cancel" }
    },
    "required": ["order_id"]
  },
  "permission_policy": { "type": "auto" }
}
```